Ingrid, a platform administrator, sets her company's preferred starting mode for Claude Code centrally. She wants to know whether that choice wins for developers whose sessions would otherwise open in auto mode, and what happens when the central settings can't be fetched.

Claude Code 2.1.326 changed both cases for sessions that start in auto mode by default. Once settings load, such a session takes the server-managed `defaultMode`, the starting mode Ingrid set. The switch depends on the settings loading.

The failure case is narrower. The session goes to Manual mode only when settings fail, there is no stored copy of them, and the organization's policy either fails too or requires it. Those conditions describe when Ingrid can expect a developer to report landing in Manual mode instead of her chosen `defaultMode`.